Sometimes a request to the Claude API gets nothing back: the network fails, or the request times out. Python code using the latest SDK handles this no-response case with a branch for `anthropic.APIConnectionError`, separate from the branch for error responses:

```python
client = anthropic.Anthropic()

try:
    client.messages.create(
        model="claude-opus-5-6",
        max_tokens=1024,
        messages=[{"role": "user", "content": "Hello, Claude"}],
    )
except anthropic.APIConnectionError:
    # A network failure or a timeout
    print("Connection failed")
except anthropic.APIStatusError as e:
    print(e.status_code)
```

One limit applies to streaming, where a mid-stream disconnect might escape the connection branch.